# Advice column: "Can one nightly job do everything?"

**The question.** *We manage our Claude Managed Agents setup with the Anthropic Terraform provider (`anthropics/anthropic`). I want one nightly job that applies the configuration, reruns the apply on any failure, and then starts an agent session from our outputs. What would you change?*

**The answer.** Three things.

First, take the session out of that job. When sessions have to start on a schedule, the feature meant for it is a scheduled deployment, used in place of starting sessions from Terraform outputs.

Second, drop the blind rerun. The provider itself declines to retry most creates after a server error or a dropped connection, in order to avoid duplicates. Such a failure doesn't prove that nothing was created: the object can exist on Claude Platform while Terraform state, the record of managed resources, lacks it. An apply that gets interrupted, for instance when the job is stopped midway, can leave the same gap. In each case, look for the object and import it if you find it. An apply that runs before the import can create a second copy or fail.

Third, add a scheduled check for drift, meaning changes made to managed resources outside Terraform. Running a plan at regular times is how you catch them, with a refresh-only plan on the same schedule:

```bash
terraform plan
terraform plan -refresh-only
```